Before a customer demo, Gabriel wants to know whether the sign-in his agent holds for an outside tool server is still good. His workaround so far has been to start a whole test job from his Rust harness and watch whether the tool call goes through.

The Anthropic Rust SDK has a direct check for this. Managed Agents credentials are stored under a vault, and an MCP OAuth credential is validated with `mcp_oauth_validate` on the beta accessor `client.beta().vaults().credentials()`.

```rust
// params: CredentialMcpOAuthValidateParams
client.beta().vaults().credentials().mcp_oauth_validate(params).await
```

The method sends `POST /v1/vaults/{vault_id}/credentials/{credential_id}/mcp_oauth_validate`, a path that identifies both the vault and the credential. Awaiting the call returns a `BetaManagedAgentsCredentialValidation`, which is a different type from the `BetaManagedAgentsCredential` returned by `retrieve`. Gabriel makes this call from his harness.